**Q: What does Datadog think comes after dark factories?**

A dark factory is a software process where agents keep working without humans on the virtual factory floor. Sesh Nalla, Datadog's VP of engineering, offered a conditional speculation tied to Temper, the Datadog kernel that verifies and deploys agent-written specifications. In Anthropic's July 21, 2026 article he said: "If agents can build software autonomously inside factories with this kind of discipline, maybe we don't need to stop at dark factories." He added that software built this way "starts to feel like an organism we can grow, cultivate, and evolve through feedback, selection, and adaptation."